The `tool_use_id` field of a `tool_result` block takes the `id` of Claude's `tool_use` block, which links the output to the call in the Claude Messages API. Placement matters too. The block goes in the content list of a `user` message, and that message follows the `assistant` message holding Claude's earlier `response.content`. With the Anthropic Python SDK, where `tool_use` is the block Claude returned and `weather` is the tool's output:

```python
messages += [
    {"role": "assistant", "content": response.content},
    {
        "role": "user",
        "content": [
            {"type": "tool_result", "tool_use_id": tool_use.id, "content": weather}
        ],
    },
]
```